**Which Rust imports does a raw-schema request need?**

*I've used Rust for years but the Claude SDK is new to me. Where do the types live for sending a plain JSON schema, and how is the call made?*

`Client` sits at the root of `anthropic`. The other five types for a structured outputs request, one that constrains Claude's response to a JSON schema, come from `anthropic::types::messages`: `JsonOutputFormat`, `MessageCreateParams`, `MessageParam`, `Model` and `OutputConfig`.

```rust
use anthropic::{
    Client,
    types::messages::{JsonOutputFormat, MessageCreateParams, MessageParam, Model, OutputConfig},
};
use serde_json::{Value, json};
```

Create the client with `Client::from_env()?`. Once you have built `params` with `MessageCreateParams::builder()`, send it with an awaited call:

```rust
let client = Client::from_env()?;
let response = client.messages().create(params).await?;
```

Both lines fit inside an `async fn main() -> anthropic::Result<()>` marked with `#[tokio::main]`.